Release managers for the Model Context Protocol (MCP) specification rotate under SEP-3398, the release cycle proposal accepted 2026-10-14. A manager spends one cycle as secondary and the next cycle as primary. Core Maintainers choose the incoming secondary before planning for the following release starts. When a manager becomes unavailable, Core Maintainers fill the seat through the same nomination and voting process used for regular selection, and they record the revised assignments.